**Checking cache warmth and hit ratio from the status line**

On Claude Code v2.1.251 or later, the status line (the bar showing your script's output) can report whether the prompt cache is warm, how many misses have occurred and what the hit ratio is. These statistics cover the main conversation and are grouped in the stdin JSON under `prompt_cache`. Before the main conversation gets its first API response, the object isn't there, so the script must cope with a missing key.

```json
{
  "prompt_cache": { "warm": true, "hit_ratio": 0.91 }
}
```